An IT technician who supports Mac users assumes that the operating system's permission pop-ups will catch a sandboxed command that tries to use other apps. That holds for only one of two actions. With `allowAppleEvents` enabled in Anthropic Sandbox Runtime (srt), a sandboxed command may send Apple Events and Launch Services open requests. Scripting an application that is already running, via Apple Events, is additionally gated by macOS TCC automation consent, so a consent step still stands in the way. Launching an application via `open` has no such gate: the command can start arbitrary applications with no user prompt, and they run outside the sandbox entirely. The technician therefore cannot count TCC consent as a safeguard against launches when deciding whether to enable `allowAppleEvents`.